A spreadsheet that lists tokens per prompt, a `max_tokens` setting and a monthly cost projection goes out of date when the unit behind those numbers changes. If the figures were gathered on Claude Haiku 4.5, each describes text as that model counted it. The same text registers as about 30 percent more tokens, the exact amount depending on the content, under the newer tokenizer of Claude Haiku 5.5. Moving to that model therefore calls for recounted prompts and a fresh check of the limit and the projection.